Where an address came from determines whether Claude may retrieve it on Claude Platform. Links in search results or previously fetched pages count, as do links in user messages and in results from the application's client-side tools. A URL that exists only because Claude wrote it is off limits. This origin check belongs to the web fetch tool and exists to reduce data exfiltration. Developers who do not want client-side tool results to count can drop them as a source with `url_sources`. Some exfiltration risk survives even with both measures in place.